**How does Docker Compose know that my new tunnel install is a separate one?**

*Hi! We have `mcp-tunnel` running on a Linux host and want another Claude Enterprise MCP tunnel stack. A sister team has the same question for Argo CD.*

Compose takes a project's name from its directory. Give the new name, such as `mcp-tunnel-3`, to the deployment directory, the one that holds `docker-compose.yaml`. Your sister team should put the new name on the Argo CD Application and on its namespace.

In both cases, swap the new name in for `mcp-tunnel` in each step and command, in setup and afterward, and do so for the new install only. Avoid reusing the existing name, since that can replace the running stack.